Renata runs a small bakery and pays for Claude Pro herself. Her nephew, a developer, uses Claude Code on his own Max account and also builds a side project on the Anthropic API. Over dinner they wonder whether the same explanation of location handling covers all of this.

It does not. The Anthropic Privacy Center article "Does Claude use my location?" is written for consumer products such as Claude Free, Pro and Max, and it also covers Claude Code when an account on one of those plans uses it. Renata's Pro account and her nephew's Claude Code sessions on Max are therefore both in scope. His API project is not: commercial products such as Claude for Work and the Anthropic API have separate documentation, which is where he should look for that project.